A domain rule written as `example.*` may have no effect on sandboxed shell commands in Claude Code, since the Bash sandbox can ignore a wildcard that comes later in the name. Two patterns are the ones to use instead. Write the exact host, like `example.com`, or put the wildcard in front to match subdomains, like `*.example.com`. These forms go into the `WebFetch(domain:host)` allow and deny rules in your settings files.